The maker of a recipe-formatting app tested a cheaper Claude model tier at low effort, saw it miss the quality bar, and crossed it off. The system prompt, however, was carried over untouched from the older model the app used before.

That fail may be false. Cruft, meaning leftover prompt material that survives a model migration, can make a cheaper tier fail an eval it would otherwise pass. In a measured migration on an ordinary-workload eval, the lower tier at low effort failed under the surviving cruft. A re-probe, which is a new run of the same tier and effort once the prompt was clean, passed, and that configuration was the eventual winner.

For the recipe app on the Claude API, the next move is to clean the prompt and run that same tier at low effort again before ruling it out.